Producers at a podcast network want to know how much reasoning each guest-research question consumes. The developer's first version read the numbers from the last response only. The second kept one global total that never went back to zero.

Both versions miss how a turn works. One turn of a tool-using agent on the Claude API can span several requests, so the Python code adds up `output_tokens` and `thinking_tokens` over all of them and restarts both counters with each question.

```python
output = thinking = 0  # at the start of each question

# after every request in the turn
output += response.usage.output_tokens
if details := response.usage.output_tokens_details:
    thinking += details.thinking_tokens

# once the turn ends
print(f"Turn: {output} output tokens, {thinking} for thinking")
```

The `if` line reads `thinking_tokens` only when `output_tokens_details` is present. The accumulation goes ahead of the `stop_reason` check, so the request that delivers the final answer is counted too.